**I'm new to this, so bear with me. If I add Pushwoosh ManyMoney to Claude, can I really set up my audience and draft my messages from the chat, or is it only for looking things up?**

You can build things with it. Pushwoosh ManyMoney, a plugin in the Claude marketplace that links an AI client to a Pushwoosh project, lets you create audience segments and events from your AI client. You can also draft presets for four kinds of message: push, email, SMS and in-app. Customer Journeys can be both built and adjusted the same way, using natural-language prompts. Drafting stops short of delivery, because the plugin's listing says sending live messages is intentionally left out to prevent accidental broadcasts.